**Writing a token query when both SDK and API tracing are on**

With SDK tracing and API tracing both set up, one Claude request produces several OpenTelemetry spans, and its token usage can repeat across them. An unfiltered sum therefore counts some tokens more than once. Filter first, then add `gen_ai.usage.input_tokens` and `gen_ai.usage.output_tokens`. From the Claude API, keep `anthropic.model_request`, `anthropic.compaction` and `anthropic.session.outcome_evaluation`. From the Anthropic SDK, keep an `anthropic.messages.create` span of kind `CLIENT` solely where its request has no API spans.